**Q: Someone told me the person behind Twilio's Feature Factory was a product manager, not a software engineer. Is that true, and how did he pull it off?**

That's true. Michael Carpenter built the Feature Factory, a self-learning development system, as a product manager working with Claude Code. He told Anthropic the project came to more than 1,000 commits over 90 days, 425 MCP tools, a published npm package and a Claude Code plugin, and said, "I can now ship code in domains where I'm not an expert."

He didn't credit the result to Claude Code writing the code for him. His explanation was a pairing: he knows Twilio's platform deeply, and Claude Code could hold the entire codebase in context and reason across it. He brought the domain knowledge, and Claude Code let him execute on it at a scale he couldn't alone.